An agent and an environment already exist for a brewery's batch-log analyzer, and the fermentation log has been uploaded. What remains is starting a run that ties the three together.

That run is a Claude Managed Agents session, created in PHP with `$client->beta->sessions->create`. A call that mounts a file passes four named arguments: `agent` with the agent's ID, `environmentID` with the environment's ID, `asyncTools` set to `['type' => 'enabled']`, and `resources` holding the file mount.

```php
use Anthropic\Beta\Sessions\BetaManagedAgentsFileResourceParams;

$session = $client->beta->sessions->create(
    agent: $agent->id,
    environmentID: $environment->id,
    asyncTools: ['type' => 'enabled'],
    resources: [
        BetaManagedAgentsFileResourceParams::with(
            fileID: $file->id,
            mountPath: '/data.csv',
        ),
    ],
);
```

Agents are persistent, so the brewery stores the agent ID once and reuses it rather than calling `agents->create` in the request path. The snippet assumes PHP SDK 1.0.0 or later.